**Repositioning the pointer without a click**

Placing the pointer at a point in the browser viewport, with no click involved, is its own action in the Claude beta Messages API. The destination is a viewport coordinate. Within the `browser` toolset, the tool for this is called `mouse_move`. It accepts input of type `BetaBrowserMouseMoveInput`, which the API reference describes as "Move the pointer to a viewport coordinate without clicking."

```
name: "mouse_move"
toolset_name: "browser"
input: BetaBrowserMouseMoveInput
```